**Getting an agent to save notes at checkpoints**

Memory is only as good as what an agent chooses to save, so the moments for saving can be spelled out. In the Claude Cookbook demo that ran clearing, compaction and the Claude API memory tool together (March 20, 2026), the work was split into a high-throughput batch and a low-throughput batch of four review files each, with a note required after each one. A comparative summary was also to go into `/memories` so later sessions could build on it. All of these instructions were written in the task prompt given to the agent.